After hearing about a Claude model meant for cyber defense, the founder of a firm that hardens firmware for industrial sensors asks a developer to switch their analysis tool over to it. The developer looks for a way to sign up and finds none.

The model in question is Claude Mythos Preview. Anthropic announced it on April 7, 2026, as part of Project Glasswing. It was offered as a gated research preview, which meant that availability was restricted, and its stated purpose was defensive cybersecurity work.

The firm's use case was defensive, but that alone did not open the door, because access to Claude Mythos Preview was invitation-only. The developer's accurate report to the founder was that the switch depended on receiving an invitation, and that the firmware tool could not be planned around Claude Mythos Preview without one.